To learn when a Claude API telemetry destination (beta) last had its settings or its enabled/disabled state changed, read one timestamp on the returned object. It won't show when spans were last delivered to the OpenTelemetry collector, because delivery results are tracked under `delivery_health` and changes there don't touch it. The timestamp for configuration and state changes is `updated_at`.